A two-person startup owns one modest graphics card, and their design runs keep exhausting its memory or slowing to a crawl. They are using Binder Gauntlet, the Claude Code skill in anthropics/life-sciences that designs and checks miniprotein binders. Its guide gives two likely causes: several tools are loaded at once, or the batch sizes suit a larger card.

The guide's advice has three parts. First, add the GPU's memory to `TOOLS.md`, the file that tells Claude how to call each tool on the machine. Second, run one tool per run and do the batching inside that run. Third, on small cards, drop the largest structure predictor from the in-session screen and use it only for the held-out check, in which a predictor kept out of that screen gives its verdict on the designs.